**Verifying another email domain just to get more Compliance API Activity Feed coverage is harmless, right?**

Not if your parent organization requires single sign-on (SSO). Verification lets the Activity Feed record account-level activities for members on that domain, but the newly verified domain also inherits the SSO requirement, for the same products.

The effect reaches beyond your members. Everyone whose email address is on that domain, whether a member or not, must then sign in with SSO. A person who is not set up in your identity provider cannot sign in. Before you verify, confirm that the people on that domain who need access are set up in the identity provider.